When you review a shell script of `ant` CLI commands for Enterprise Frontier Safeguards (beta) customer-owned storage on Claude Platform, sort the commands by what they act on. Any command aimed at an External Storage, the Admin API's record of your Google Cloud Storage bucket, already carries `anthropic-beta: efs-2026-10-01`. Check the attach and detach commands more closely. They are workspace requests that set `inference_data_privacy`, and the CLI won't add the header there. Each one should pass `efs-2026-10-01` with `--beta`.